An agent built on Claude Fable 5 may list a computer use tool of type `computer_20251124` and send the beta header that the tool needs. Point the same request at Claude Fable 5.2 and it fails with a 400 error, unless the request runs on Amazon Bedrock, the single platform exempt from the rejection. The tool declaration is what has to change: on Claude Fable 5.2, declare the computer use toolset, named `computer_toolset_20260801`.